**Q: I've got a working JSON body for creating an agent through the Claude API. I assumed I could translate it line by line into HCL for the Anthropic Terraform provider. Any catch?**

There is one: the arguments of the provider's resources can have a different shape from Claude API request bodies, so a direct translation isn't reliable. An agent's `tools` entries are a good example. In Terraform each entry is keyed by its type:

```hcl
{ agent_toolset_20260401 = {} }
```

Look up arguments on each resource's page in the Terraform Registry under `anthropics/anthropic`, or in the `docs/resources/` folder of the provider's GitHub repository, `anthropics/terraform-provider-anthropic`. That repository also keeps working configurations in `examples/`. The provider is in beta, so expect breaking changes between versions.